Reading a ticket, updating a record in a team service, or calling a tool that exists only on the company network all require an agent to act outside its own environment. In self-hosted Claude Managed Agents, the feature that fits these needs is a Model Context Protocol (MCP) server, which gives the agent tools for working in the other system.